**Three cases for a `user.message` kickoff**

`user.message` is the alternative to `user.define_outcome` for starting a Claude Managed Agents session, and only one of them is used as the kickoff. It suits three kinds of work:

- Conversational sessions.
- Agents that answer a stream of questions or requests.
- Runs that change records in an outside system, tickets for example, and produce no artifact.

`user.define_outcome` with a rubric remains the default when the job is a single deliverable.